**Inbound and outbound credentials on a self-hosted Claude Managed Agents server**

Requests flow in two directions on a self-hosted Claude Managed Agents Compose stack, and each direction has its own key. For outbound model calls, the server uses a Claude API key from the Claude Console, stored in `.env` as `ANTHROPIC_API_KEY`. Inbound calls from applications carry the generated server API key, stored as `CMA_SERVER__API_KEY`. The naming can mislead: a terminal set up for the `ant` CLI exports the server key, not the Claude API key, under the name `ANTHROPIC_API_KEY`:

```bash
export ANTHROPIC_API_KEY=$(grep '^CMA_SERVER__API_KEY=' .env | cut -d= -f2)
```